Is the agent toolset, with built-in tools like `read`, `edit` and `grep`, eligible for HIPAA when considered separately? It is not. The ineligibility is set for the whole product and reaches every sub-feature, with no exception stated for any model or platform. The agent toolset is one such sub-feature of Claude Managed Agents, which is in beta and not eligible for HIPAA.